**Q: I assumed the VideoRecompress Studio plugin for Claude was a single tool. Is that right?**

Not quite. The listing for the VideoRecompress Studio plugin on claude.com shows two included components. The first, named Videorecompress Studio, is marked as running on your computer. The second, contenta-video, compresses and re-encodes video files through the VideoRecompress Studio CLI, a command-line interface whose command is `videorecompress`. Someone adding the plugin to Claude therefore gets both pieces: the one that runs locally on the machine, and contenta-video, which uses the `videorecompress` command to do compression and re-encoding.